`max_tokens_to_sample=256` in a Text Completions call is written as `max_tokens=256` after the call is ported to `client.messages.create()` in the `anthropic` Python SDK 1.x. The keyword changes and the number is carried across. Its neighbor `stop_sequences=` needs no rename, because the Messages API method accepts it under the same name that `client.completions.create()` used in 0.x.

```python
# 0.x, client.completions.create()
max_tokens_to_sample=256

# 1.x, client.messages.create()
max_tokens=256
```